# How to let a user pick several plain values in an MCP form

This procedure applies to Model Context Protocol (MCP) version 2026-07-28, where a form-mode `elicitation/create` request carries a `message` for the user and a `requestedSchema` that describes the form's fields.

1. **Confirm the schema.** MCP has four current schemas for a fixed set of choices: `TitledSingleSelectEnumSchema`, `UntitledSingleSelectEnumSchema`, `TitledMultiSelectEnumSchema` and `UntitledMultiSelectEnumSchema`. They vary along two lines, one value or several, and options with or without display titles. Several values without titles means `UntitledMultiSelectEnumSchema`.
2. **Set the type.** Write `"type": "array"`.
3. **List the choices inside `items`.** This member is required, and it holds `"type": "string"` plus an `enum` array of the values to choose from.
4. **Bound the selection if needed.** Add `minItems` for the minimum number of items to select and `maxItems` for the maximum. Both are optional, and both are also available on `TitledMultiSelectEnumSchema`.
5. **Add optional extras.** The field may have a `title`, a `description` and a `default` array of strings.
6. **Place the field under `properties`.** The `requestedSchema` allows top-level properties only, without nesting.

The resulting request parameters ask for one or two colors, with Red and Green as the default:

```json
{
  "mode": "form",
  "message": "Please pick your colors",
  "requestedSchema": {
    "type": "object",
    "properties": {
      "colors": {
        "type": "array",
        "minItems": 1,
        "maxItems": 2,
        "items": {
          "type": "string",
          "enum": ["Red", "Green", "Blue"]
        },
        "default": ["Red", "Green"]
      }
    },
    "required": ["colors"]
  }
}
```

The property name `colors` is this example's own choice.